A QA tester at a fitness startup reports three oddities in the agent's consent prompts. One reads "Please visit [link removed] to continue," another shows only "[link removed]," and a third is blank.

All three are normal in Claude Managed Agents on Amazon Bedrock (beta API). The text is the `message` of a URL request in an `agent.mcp_elicitation` event, where an MCP server asks a person to open a link. It is plain text of at most 10,000 characters, and it is empty when the server gave none.

The service takes the link out of this text. A word that holds the link's host reads `[link removed]`. The whole message reads `[link removed]` when another word holds a part of the link that can be secret. The link itself is in `url`. The app should render `message` as plain text and never make an address in it clickable.